Mei, a contracts manager, is asked during setup who handles which escalations at her company. The answer already fills a long document, and she dreads retyping it from memory.

She should not have to. The cold-start-interview skill, the setup interview of the ai-governance-legal plugin in Anthropic's claude-for-legal repository, tells Claude to assume that such information is probably written down somewhere. It lists a company description, playbook, escalation matrix, style guide, handbook, jurisdiction list and matter portfolio. For these, Claude is to prompt for a link or a paste before asking the user to type.

The default ask for anything longer than a sentence is "Paste a link or a doc, or give me the short version." The skill's reasoning is that an interviewer who makes people re-type what they have already written has failed the first job of an interviewer.